Dropdown selects in Zoom's Chatbot API are card elements that present a user with options to choose from. The team-chat skill of the partner-built Zoom plugin, a Claude plugin for planning, building and debugging Zoom integrations that lives in the anthropics/knowledge-work-plugins GitHub repository, names three uses for them in its dropdown selects example: picking a channel, selecting a user, and selecting from a fixed list. That example is the file `partner-built/zoom-plugin/skills/team-chat/examples/dropdown-selects.md`.